**When the login service publishes OAuth metadata only**

Diego is connecting his C# scheduling server to his company's authorization server, the service that signs users in and issues access tokens. It describes itself at `/.well-known/oauth-authorization-server`. Out of habit he gave ASP.NET Core only the service's base address through the `Authority` option, and the server never looked at that document.

`Authority` searches solely for OpenID Connect Discovery metadata. For a Model Context Protocol (MCP) server built with the C# SDK and ASP.NET Core's JWT bearer authentication, the fix is to name the metadata URL directly with `MetadataAddress` inside `AddJwtBearer`, in place of `Authority`:

```csharp
var metadataUrl = "https://auth.example.com/.well-known/oauth-authorization-server";

builder.Services.AddAuthentication(JwtBearerDefaults.AuthenticationScheme)
.AddJwtBearer(options =>
{
    options.MetadataAddress = metadataUrl;
});
```

Diego substitutes his own host name. The URL has to be HTTPS, because JWT bearer authentication downloads metadata over HTTPS only, and other URLs make requests fail with a `500`.